**Will `claude plugin configure` print my plugin's secret values?**

*One of my plugin's options is marked sensitive. What ends up on screen if I run this?*

The text of a sensitive option is never printed. Run without flags, `claude plugin configure` (Claude Code v2.1.285 or later) prints no saved values at all. It lists each option with up to three labels, in this order:

- `required` or `optional`
- `sensitive`, if the plugin's manifest declares the option sensitive
- `set` or `not set`

Adding `--json` changes the output. The JSON includes the saved values of options that aren't sensitive, while the text of a sensitive option is still left out.

```bash
claude plugin configure formatter@my-marketplace --json
```